Control over where retained prompts and responses are stored is something a company can extend to the customers it serves with Claude on Amazon Bedrock. It can do so only for covered models, and not for any traffic carrying protected health information. The program behind this customer-controlled storage is Enterprise Frontier Safeguards (EFS), and the company makes it available to its end customers by becoming an EFS platform.